**The stale flag in the On-Call Kit**

"Stale" is the state that Anthropic's On-Call Kit (anthropics/oncall-kit) assigns to an active incident that has been quiet past the policy window. The kit permits Claude to raise this flag only on three independent signs of abandonment, and Claude must post the evidence together with the flag. In the kit's words, "It is a nudge, never a closure." As soon as a human posts an update, the incident moves from stale back to active.